**Q: We're on Claude Models on Google Cloud (Anthropic managed), and I was told that reading live pages means building our own scraper. Still the case?**

You don't need one for fetching pages. Claude Models on Google Cloud (Anthropic managed) makes Claude's web fetch tool available for all models, through two APIs. The tool retrieves full content from specified webpages and PDF documents.

In the Messages API, add a `web_fetch` tool to the request's `tools`, and put settings such as `max_uses`, domain lists, `citations` and `max_content_tokens` on that tool. In Managed Agents, web fetch belongs to the agent toolset and is on by default once the toolset is added. There, `max_uses`, `citations` and `cache_control` are not available, and domain lists take no paths.